`/pre-meeting`, the skill in Anthropic's Claude for Financial Advisors plugin that prepares a client review document, lists several actions as out of scope. It never places, stages or confirms a trade. It does not send anything to the client: the prep document is for the advisor, and sharing it is the advisor's call, made through their normal workflow. It also does not invent plan probabilities or performance figures.